A tool result in a Model Context Protocol (MCP) application moves in stages after the tool has run. The MCP client passes it to the application server, and the application server sends it to Claude as part of a follow-up message. With that information in hand, Claude writes the final answer, such as "Your repositories are...", which goes back through the application server to the user.